Objection handling, rapport, product knowledge and next steps are the four things a rep is scored on in each practice session, with the scorecard arriving as a Slack direct message. The session is spoken, using speech-to-text and text-to-speech, and begins with the agent already playing a dealer. Custom tracks cover roles from sales through support. These features belong to the dealer roleplay agent that Impel, an automotive AI company, built with Claude and that Anthropic describes in its customer case study.